**Cleaning up a Claude Code test environment after CI**

For the next CI run to begin clean, the finished run should remove the Claude Code self-hosted environment it created. Self-hosted environments are a public beta available to Team and Enterprise plans. The cleanup request includes the headers `anthropic-beta: ccr-byoc-2025-07-29` and `anthropic-version: 2023-06-01`. An Owner's bearer token goes in through stdin using curl's `-H @-`, supported from version 7.55. With the environment's ID held in `$ENVIRONMENT_ID`, the request is a DELETE to `https://api.anthropic.com/v1/code/runners/self-hosted/pools/$ENVIRONMENT_ID`.